`startup_failure_reason` in the Claude Agent SDK for TypeScript says why a start failed, and two releases added values to it. Version 0.3.331 added `sideload_flags_disabled`, for a start that managed `disableSideloadFlags` refuses over a flag or launch option. Version 0.3.334 added three more: `resume_target_not_found`, for the result Claude Code writes when `--resume` finds no conversation to load, and both `consumer_terms_review_in_terminal` and `consumer_terms_accept_on_web`, for a start that ends because the updated Consumer Terms wait for an answer.